Code that parses the Claude Compliance API activity feed may meet a result value it has never seen on an event about registering an identity issuer with an MCP server's authorization server. The way to handle it is to fall back on `outcome`: an unknown code that arrives with "refused", for example, is handled as a refusal. The fallback is needed because values can be added over time to the `result_code` field of the `mcp_server_managed_auth_issuer_registered` activity, returned by GET `/v1/compliance/activities`.